**Can Claude batch tool calls instead of doing them one by one?**

*I heard something about Claude Code writing a script to call its own tools. Is that real, and is it Python?*

It's real, it's called Code Mode, and the language is JavaScript. With Code Mode, Claude can make several tool calls in a single step: Claude writes JavaScript that performs the calls, and Claude Code executes that JavaScript in your session. The division of labor is that Claude authors the code and Claude Code runs it. Keep in mind that Code Mode is an experimental Claude Code feature.